**How to capture project knowledge the way the Feature Factory does**

The Feature Factory is a self-learning development system that Twilio product director Michael Carpenter built with Claude Code. It runs a brainstormed idea through specialized subagents for architecture, spec, test generation, development, review and documentation, and it yields specs, tests, working code and docs. These steps follow what Carpenter described in Anthropic's customer Q&A about making that pipeline keep what it learns.

**Step 1: Know what failed first.** Carpenter began with a simple learnings file, where he wrote down API quirks and debugging insights. By his account, that approach failed within four sessions.

**Step 2: Have hooks write the suggestions.** His replacement was what he called a "documentation flywheel." Hooks write suggestions to a file that Claude can read.

**Step 3: Clear suggestions automatically.** In the flywheel, the suggestions auto-clear when the docs are actually updated.

**Step 4: Capture learnings at the moment of error.** Carpenter built hooks that catch new learnings whenever an error occurs.

**Step 5: Store domain knowledge in skills.** Custom skills in the Feature Factory capture domain knowledge from every session.

**The test to apply.** Carpenter offered a theory for why the flywheel was the right next step: "the system capturing knowledge has to be lower-friction than the discipline it replaces." This is his own explanation, drawn from one project. He also said that the learning, more than the subagent pipeline itself, is the system's real leverage.